Claude's memory tool, a client-side directory of files that persists across conversations, does not depend on model choice for availability. The Messages API supports it for all models, including `claude-opus-5-6`, `claude-sonnet-5-6` and `claude-haiku-5-5`. Model choice becomes relevant in a different place, zero data retention (ZDR). The tool is ZDR eligible, but restrictions apply when the selected model is one of the Covered Models.